**Q: Does the order matter in a latency report for a Claude API project, or can I tell it chronologically?**

Keep this section order and stay flexible about the rest:

1. Today's speed, taken from logs or marked "not measured yet".
2. Results.
3. What was assumed: scope, the wait and percentile, quality bar, cost limit, platform, and where and when the baseline was measured.
4. Where the time goes.
5. What was tried, with what happened to each option.
6. What's left, and the next step.

"Not measured yet" is an acceptable opening entry, because a timed run measures today's speed beside each change. A full report suits work with tables, while one change needs only a short before-and-after.